**Does the tunnel's server cert need `ExtendedKeyUsage`?**

*Our issuing template omits that extension. Will the MCP tunnel proxy's certificate still qualify?*

Omitting it is allowed. The rule is conditional: when `ExtendedKeyUsage` is present, it has to include `serverAuth`.

`AuthorityKeyIdentifier`, by contrast, is mandatory and must match the CA's `SubjectKeyIdentifier`. The server certificate, which the proxy presents during inner TLS, must also be signed directly by a CA registered on the tunnel, with no intermediates, and be within its validity period. Keys are RSA 2048-bit or larger, or ECDSA P-256 or larger, with a SHA-256 or stronger signature. Its Subject Alternative Name needs a DNS name matching `<route>.<tunnel-domain>`.

These rules concern certificates from your own PKI. MCP tunnels on Claude Platform are in research preview.